To coordinate next week's schedule, a user can ask Claude to take upcoming events into account. For work at the level of a single shift, the user can instead have shifts drafted, assigned and published one at a time. These options belong to Planday, the early-access scheduling integration listed in the Claude marketplace, which connects Claude to a Planday account.